**I'm new to Claude Managed Agents. What's the minimum I need to hand over to get an agent running on a timer, and what's extra?**

You want a scheduled deployment, a beta feature that starts agent sessions on a cron schedule. Creating one means supplying the session configuration that execution needs, together with a `schedule` (spelled `Schedule` in the C# and Go SDKs). Agent configuration and environment configuration are both mandatory; in the Python SDK they are the `agent` and `environment_id` arguments. At least one initial event, which starts each session's work, is needed as well. Everything in the following group is optional: files, GitHub repositories, memory stores, and vaults. Add those only when the job uses them.